Naming the exact folders, channels or senders, fixing a time window, and stating what to surface and what to skip turns a vague request into an effective one. One illustrative example: "Check #eng-leads, #exec-staff, and any DMs from Priya or Marcus from the last 72 hours. Surface anything where I was @-mentioned, anything tagged urgent, and anything where a decision is pending on me. Ignore standups and bot posts." It replaces the weaker "Find anything important in Slack." A research example improves "Summarize what's happening with the pricing project" the same way. Both pairs appear in Anthropic's Claude Cowork Product Guide.